"Set up JIT or SCIM provisioning" is the Claude Help Center guide to the additional provisioning features, including group mappings, for Team, Enterprise and Claude Console organizations with single sign-on. It serves three needs: assigning roles or seat tiers automatically from Identity Provider (IdP) group membership, using SCIM directory sync for automatic provisioning and deprovisioning, and managing access across multiple organizations. An example of the third is a Team or Enterprise organization and a Console organization linked to the same parent, where admins control which users are provisioned to each.